**Q: Hi! I'm trying the Claude Cookbook's GitHub MCP example and got stuck on credentials. GitHub offers several token options, and I don't know which to choose or where it goes.**

You need a GitHub Personal Access Token. For this demo, the easiest choice is a "Fine-grained" token with the default options, meaning public repos and no account permissions. Store it in your `.env` file under the name `GITHUB_TOKEN`:

```
GITHUB_TOKEN="<token>"
```

The example, built on the Claude Agent SDK for Python, loads that file with `load_dotenv(override=True)` and passes the value to the GitHub MCP (Model Context Protocol) server in the server definition:

```python
"env": {"GITHUB_PERSONAL_ACCESS_TOKEN": os.environ.get("GITHUB_TOKEN")},
```

You'll also need Docker running, since this server runs in a container.